Agent identity, the access model of Claude Tag, replaces the question "what can this user do?" with "what can this agent do in this compartment?" It departs from per-user Access Control Lists. A channel member without direct access to a repo can ask Claude to read that repo, if the channel's profile grants Claude that permission. Anthropic describes this as unusual but thinks it is a necessary step toward an access model that works for autonomous, multiplayer agents.